# Briefing: Which Skills and Accounts the Tenant-Scope Rules Cover

**Subject.** Anthropic's Small Business plugin includes `small-business/shared/tenant-scope.md`, published in the anthropics/knowledge-work-plugins repository on GitHub. Its title states the principle: "a connected document store is not the owner's by default." Four rules follow from it and are shared across the plugin. In short, they tell Claude to confirm ownership before reading, search by name, never replace a missing data connector with a document store, and discard anything from a mismatched store.

**Skills.** The rules govern `grant-rfp-writer` first, for the past submissions it takes from Drive or M365. The same four rules are linked at the first read in eight more skills:

- `proposal-builder`
- `contract-review`
- `job-post-builder`
- `hiring-screener`
- `inbox-manager`
- `speed-to-lead`
- `outreach-composer`
- `invoice-chase`

**File stores.** Google Drive, M365, Notion and Dropbox are the named document stores, and each serves as input for the owner's own files only. Ownership is confirmed ahead of the first read. Either the account's email domain or display name agrees with the `## Business context` block (business name and website domain), or the owner has named the folder or file during the session.

**Mailboxes.** Email falls under the same rules, because a mailbox is treated as a document store for this purpose. Being connected does not make a Gmail or Microsoft 365 account the owner's. It qualifies only when its address matches the business context or when the owner names it.